A nightly job that Tomás maintains for a small game studio rewrites the list of office and build-server addresses permitted to use the studio's Claude organization. One morning the log shows a single failure with HTTP status 409, and he wants to know whether the list was left half-updated.

It was not. The job calls Replace IP Allowlist in the Claude API's beta organization API (`POST /v1/organizations/ip_allowlist`), and the error in the log was:

```
error_code: "ip_allowlist_busy"
```

The endpoint returns `ip_allowlist_busy` when other changes to the organization were in progress at the time of the request. In that case nothing was saved. The remedy is to repeat the request, so Tomás can have his job send the same call again when it sees this code.